Making a slide look appealing, laying out an analytical spreadsheet and carrying out complex edits to a Word file cleanly each call for expertise. Anthropic's case study on Box says this expertise comes packaged in skills that Anthropic has already built, covering PowerPoint, Excel, Word and PDF. When Box wanted its Box Agent to generate files, it turned to those pre-built skills, which it reaches through Anthropic's Skills API.